**There are two `model` fields in the advisor example and I'm lost. Which is which, and whose price do I pay?**

The top-level `model` is the executor, which does the task. The required `model` inside the tool definition is the ID of the advisor, which gets consulted for guidance. In Python, using the beta advisor tool on the Messages API:

```python
response = client.beta.messages.create(
    model="claude-sonnet-5",  # executor
    max_tokens=16000,
    betas=["advisor-tool-2026-03-01"],
    tools=[{
        "type": "advisor_20260301",
        "name": "advisor",
        "model": "claude-opus-5-6",  # advisor
    }],
    messages=[{"role": "user", "content": "Build a worker pool in Go."}],
)
```

Advisor calls here are billed at `claude-opus-5-6` rates, while most token generation happens at the executor's rates. You can't combine models freely: the advisor has to form a valid pair with the executor.